**What `VectorIndex.search` returns**

The `search` method of `VectorIndex`, the custom Python vector database class in the Claude Academy course "Claude with Amazon Bedrock", returns (doc, distance) pairs. In each pair, `distance` is the cosine distance score and `doc` holds the stored metadata, with the chunk's text available as `doc["content"]`. The loop below unpacks the pairs and prints each score followed by the first 200 characters of the chunk.

```python
results = store.search(user_embedding, 2)

for doc, distance in results:
    print(distance, "\n", doc["content"][0:200], "\n")
```